How finely should retrieved content be chunked before it goes to the Claude Messages API? That depends on how much quoted text each citation should show. If a product manual is pasted in as one piece, a citation for a single detail returns the whole manual, because supported models such as `claude-opus-5-6` cite whole blocks and not substrings. If the manual is divided into short, focused pieces, the citation can be limited to the piece that holds the detail. The division is made by placing multiple `text` blocks in the `content` array of the `search_result` block.